Finding creators, reviewing their campaign submissions and running a campaign are each handled by a separate skill, named find-creators, review-campaign-posts and run-creator-campaign respectively. Alongside those three skills comes a connection to app.hermoso.ai, called Hermoso Creator Campaigns. All of these are included in one Claude marketplace plugin, Hermoso Creators & Affiliates.